**Q: After a "Remote Control disconnected" login error in Claude Code, do I always have to turn Remote Control back on by hand?**

Not always; the end of the message tells you. The usual recovery takes two commands: `/login` to sign in again, then `/remote-control` to reconnect the session. The exception is any message that ends with `run /login to restore Remote Control`, such as:

```text
Remote Control disconnected — OAuth token unavailable — run /login to restore Remote Control
```

For those, `/login` is enough, because Claude Code reconnects Remote Control by itself once you have signed in. For the other login messages, including those ending `run /login, then /remote-control`, run both commands.